Users signed in through Bedrock SSO or an AWS profile can re-authenticate ahead of an error because Claude Desktop alerts them as expiry approaches. The alert shipped for third-party (3P) deployments on 2026-07-07, in version 1.19367.0, as a "session expires soon" warning.